Whoever writes an Agent Skill should not be the person who reviews it. This principle is called separation of duties, and it accompanies two prerequisites for enterprise approval. One is a security review against the Skill review checklist, which includes running scripts in a sandbox and searching for adversarial instructions. The other is an evaluation suite of test queries. All three belong to the create and review step in managing Skills for Claude.